**Skills: contents, delivery and use**

Workflows, context and best practices for a domain are what a skill carries in Claude Managed Agents (beta), and they turn a general-purpose agent into a specialist. A skill can reach the agent in either of two ways: attached through the `skills` array on the agent definition, or loaded from a GitHub repository mounted on the session. In both cases the agent uses the skill automatically when it is relevant to the task at hand.